**Telling auto mode decisions from permission rules in Claude Code telemetry**

To see whether auto mode's classifier or a permission rule decided a tool call, read Claude Code's OpenTelemetry `tool_decision` events. From version 2.1.301, released October 15, 2026, they carried `permission_mode` and `classifier_verdict` for that purpose. Learning which built-in rule was matched when the classifier blocked a call depends on `OTEL_LOG_TOOL_DETAILS=1`; with it, the rule's name appears in `classifier_category`.